**What Claude found** and **What to do** are two parts of a risk detection finding in Claude Managed Agents, shown when the finding is expanded. The first describes the act, meaning what the agent did. The second recommends a fix. Alongside them, **From the transcript** supplies the evidence for the finding.